**The `api` and `read_api` scopes for Claude Tag's GitLab token**

Two scopes matter for the GitLab personal access token used by Claude Tag. The `api` scope grants read and write access, and Claude requires it to create and update issues, post comments and act on pipelines. The `read_api` scope is read-only. It is chosen in place of `api` when Claude should browse GitLab and answer questions but never write.